Whether the MCP server introspects tokens decides if a Keycloak realm for self-hosted Claude Managed Agents has one client or two. If it does, the administrator adds another client beside the deployment's, turning **Client authentication** on and **Standard Token Exchange** off. Every client scope must also reference it, through an additional **Audience** mapper that selects it in **Included Client Audience**. This added client is the introspection client.